A middleware that needs a request's settings, `fallbackState` for example, can get them from the Anthropic PHP SDK without extra wiring. The SDK always passes a third argument holding client options merged with per-call options. An existing callable whose third parameter means something different must be rewritten for that reason. Do not modify the object, because all middleware and all retries of that request use the same one. Its type is `Anthropic\RequestOptions`.

```php
use Anthropic\RequestOptions;
use Psr\Http\Message\RequestInterface;
use Psr\Http\Message\ResponseInterface;

$withOptions = static fn (RequestInterface $request, \Closure $next, ?RequestOptions $options = null): ResponseInterface => $next($request);

$client = new Client(requestOptions: ['middleware' => [$withOptions]]);
```